Someone who wants to avoid phishing, scams, and malicious content before clicking can share the doubtful item in a Claude chat and have it analyzed. The item may be a link, an image, a message, a text, or an email. This is a function of the Norton plugin in the Claude marketplace, whose listing by Norton describes the analysis as instant and says cyber safety guidance comes with it.